**One progress line per round of tool calls**

Priya maintains a research assistant built on the TypeScript Agent SDK (`@anthropic-ai/claude-agent-sdk`). Her agent makes several tool calls in one batch, and she wants a single progress line for each batch. Her workaround is a counter that guesses when the last call has finished.

The `PostToolBatch` hook replaces the counter. A hook is a callback that the SDK runs at a named event, and this event fires once after every tool call in a batch has resolved, before the next model request. The callback receives a `PostToolBatchHookInput`. Its `tool_calls` array holds `PostToolBatchToolCall` objects, each with `tool_name`, `tool_input`, `tool_use_id` and an optional `tool_response`.

```typescript
function logBatch(input: HookInput) {
  if (input.hook_event_name !== "PostToolBatch") return;
  const names = input.tool_calls.map((call) => call.tool_name);
  console.log(`Finished ${names.length} calls: ${names.join(", ")}`);
}
```

Because `tool_response` is optional, any code that reads it checks for `undefined` first.